A file check, the Inference hooks beta in which a Claude Enterprise organization's AI security server allows or denies claude.ai uploads, starts from the act of attaching. The details of a covered file go to the server when the member attaches it, not later when the member sends the message. Organizations should tell their members about this timing.